# Recipe: giving a Claude Managed Agent an MCP server by URL in Java

**Goal.** Create an agent in Claude Managed Agents (beta, Anthropic Java SDK) that can use the tools of a URL-based MCP (Model Context Protocol) server, with GitHub's server as the example.

**Ingredients.** Two parameter classes, both from the package `com.anthropic.models.beta.agents`:

```java
import com.anthropic.models.beta.agents.BetaManagedAgentsMcpToolsetParams;
import com.anthropic.models.beta.agents.BetaManagedAgentsUrlMcpServerParams;
```

**Step 1: describe the server.** The description consists of a name and a URL. It carries no authentication, because that is stored in a vault, a credential store that the session attaches.

```java
var server = BetaManagedAgentsUrlMcpServerParams.builder()
    .name("github")
    .url("https://api.githubcopilot.com/mcp/")
    .build();
```

**Step 2: describe its toolset.** An agent that declares a server also adds an MCP toolset for it. The toolset points to the server by name, so the string passed to `mcpServerName` repeats the one from step 1.

```java
var serverTools = BetaManagedAgentsMcpToolsetParams.builder()
    .mcpServerName("github")
    .build();
```

**Step 3: combine them.** The server goes to `addMcpServer`, and the toolset goes to `addTool`. In this snippet `agentToolset` stands for a `BetaManagedAgentsAgentToolset20260401Params` object built beforehand.

```java
var agent = client.beta().agents().create(AgentCreateParams.builder()
    .name("GitHub Assistant")
    .model(BetaManagedAgentsModel.of("claude-opus-5-6"))
    .addMcpServer(server)
    .addTool(agentToolset)
    .addTool(serverTools)
    .build());
```

**Notes.** `addTool` appears twice on purpose. The builder accepts repeated calls, which is how a single agent holds the agent toolset and an MCP toolset together. If the server is later given another name in the code, change `mcpServerName` to match it. Agents are persistent, so this create call belongs in setup code, and the returned `agent.id()` is stored for the sessions that follow.